# Troubleshooting: is my toolchain supported by the Anthropic SDK for TypeScript?

When `@anthropic-ai/sdk`, the Anthropic SDK for TypeScript, misbehaves in a build, a test run or an app, rule out an unsupported environment before you debug your own code. Four checks cover common setups.

**The project compiles with TypeScript 4.x.**
The SDK supports TypeScript >= 5.0. A 4.x compiler is below that line, so upgrade to TypeScript 5.0 or a later release and build again.

**The server runs Node.js 18.**
Support begins at Node.js 20 LTS. There is a second condition as well: the Node.js version must be non-EOL, which means it has not reached end of life. A version numbered 20 or higher falls outside support once it has reached end of life, so check both the number and the status.

**Tests run under Jest with `"jsdom"`.**
Two things must hold for Jest. The version has to be 28 or greater, and the environment has to be `"node"`. At this time the SDK does not support `"jsdom"`, even on a recent Jest release. Move the tests that use the SDK to the `"node"` environment.

**The code is inside a React Native app.**
React Native is not a supported environment for the SDK at this time, and there is no minimum React Native version to upgrade to. Place the SDK calls in a supported runtime instead, such as a non-EOL Node.js release at version 20 LTS or later.